Pressing the thumbs up/down feedback button, joining the Trusted Tester Program, and choosing to let chats and coding sessions improve Claude are all user actions after which Anthropic may use that material to improve its models. The first two are examples of explicitly providing materials and of explicitly opting in to training. One further case is not a user choice: a conversation flagged for safety review. Together these make up the four data usage cases for Claude.ai consumer offerings such as Free, Pro and Max.